Twelve vendor agreements sit in a folder, and a contracts manager needs each one marked up with proposed changes. He would prefer not to feed them to an assistant one at a time and supervise every pass.

Going through a folder to redline multiple contracts is one of the examples Anthropic gives of what Claude Fable 5 does well. According to Anthropic, the model is particularly effective at carrying out multi-step workflows on its own for extended periods of time, testing and evaluating its results as it goes. Anthropic's other examples are conducting deep research that the model incorporates into a first-draft memo, and performing due diligence before generating board presentations. In Claude Cowork, Anthropic's agentic AI system for knowledge work, the manager can share the folder, select Claude Fable 5, and delegate the redlining as one complete job.